A tunnel client on a Claude Enterprise MCP tunnel is either a pod or a host, and the count is taken over every install together. When that total exceeds three, one client can be refused. A certificate option change adds a second install with clients of its own, so its first step is to stay within three. If the tunnel has two added hosts, remove one of them before you add the second install.